Restricting a Slack search to a period of time can be done by day or by month. For a whole month, the query names it, as in `during:january`, following the pattern `during:month`. For a single day, the form is `on:YYYY-MM-DD`. Messages earlier than a date are found with `before:YYYY-MM-DD` and later ones with `after:YYYY-MM-DD`. These are the date filters given in the slack-search skill of the Slack plugin in anthropics/knowledge-work-plugins.